Effort reduction means moving Claude Fable 5 to a lower effort level, for example from the recommended default of `high` down to `medium` or `low`. Effort is the control that trades intelligence against latency and cost. Two signals call for the change: a task completes but takes longer than necessary, or you want a working style that is quicker and more interactive.